A field surveyor sends messages to her Telegram bot from remote sites and wants a quick sign that each one arrived. She chose an emoji she liked, but no reaction ever appears.

The setting is `ackReaction` in the Telegram plugin for Claude Code, which reacts to inbound messages on receipt. Telegram accepts only a fixed whitelist of reaction emoji and silently ignores anything else, so an unlisted emoji produces no reaction and no error. Whitelisted choices include 👍, 🔥, 🎉 and 👀. She can switch to one of those:

```
/telegram:access set ackReaction 👀
```

If she later wants no acknowledgement at all, an empty string turns it off:

```
/telegram:access set ackReaction ""
```